Conversation deletion on Claude's consumer products, such as Claude Free and Claude Pro, removes the deleted conversation and leaves other account data in place. Data associated with the account, like projects and account information, is kept afterward. That data remains until the user deletes it or deletes the Claude account itself.